Imagine that someone archived a nightly job two days after the last backup of a self-hosted Claude Managed Agents database. Once that backup is restored, the job is active again on its old schedule, because the archive action came later than the backup. Later pauses and edits are lost in the same way. This is the behavior of scheduled deployments in backups from 0.20.0 onward, and the remedy is one bulk pause of all of them in the restored database, done ahead of starting a server.